**Where the fraud-detection skill keeps its files**

Everything that the fraud-detection skill in anthropics/healthcare fetches or generates is stored outside the plugin install path, since that path is wiped on upgrade. The default location is `~/.claude/data/healthcare/fraud-detection/`. Setting `$CLAUDE_HEALTHCARE_DATA` changes the parent directory, and each skill appends its own name to it. The value is resolved once per run:

```bash
export CLAUDE_HEALTHCARE_DATA="${CLAUDE_HEALTHCARE_DATA:-$HOME/.claude/data/healthcare}"
```

Two subdirectories sit under the skill's folder.

**`data-cache/`** holds the public reference layer. The skill's detectors cite against `data-cache/reference/<quarter>/reference.duckdb`, which receives everything keyed. Policy PDFs, such as the NCCI manual and MLN articles, arrive as text files under `reference/<q>/policy/*.txt` so that they can be searched with grep. Running `scripts/fetch-reference.js 2026q3` and `scripts/fetch-enrichment.js` with node fills this layer from about 34 sources. That happens on the first run or when a new quarter is requested, and it is skipped when the file is already there. For a failed fetch or a missing table, `REFERENCE-DATA.md` has source URLs and recovery guidance.

**`out/`** holds results. The workflow runs Detect, Adjudicate and Synthesize in turn. Detect, the deterministic sweep in `scripts/screen.js` that involves no model, writes `referrals.detect.json`. Synthesize later puts one agent on each provider to write the investigator narrative, and adds novel-lead discovery with adversarial verification. The skill tells Claude to render packets for review into `$CLAUDE_HEALTHCARE_DATA/fraud-detection/out/` and not to send or publish them on its own. What happens to them next is decided by the payer's SIU (special investigations unit) workflow.